**Can Claude actually dig through my different work tools and turn what it finds into a presentation?**

Yes, that is a use case for Claude Cowork. You give it a starting point, and it chases leads across scattered sources such as Slack, Google Drive, email and your local files. Because it reads across those places, it can surface things that no single source shows on its own. It then builds the presentation around the through-line, meaning the one argument that ties the findings together. Claude Academy teaches this as "Source insights from your tools to build a deck" and lists it at about 15 minutes. Its worked example is a quarterly board deck. You'll need Claude Desktop with access to local files and at least one connected source.